hubspot-crm-data-quality is an audit skill that comes with HubSpot Skills - Automations.app, a plugin in the Claude marketplace offering Agent Skills for HubSpot. The listing gives it six targets within the HubSpot CRM: contacts, companies, deal associations, duplicate records, owners, and missing CRM fields. Its stated action on all six is to audit them, which makes it the plugin's skill named for the quality of CRM data.